When a pull request is already open and you don't want Claude to review it, the Claude Code command to type is `/steward`. When you have just finished a change and want the review included, type `/ship`. Cost works the same way for either choice: the work happens in your session, so it is counted against your plan's usage or billed through the API.